Inventory reports, bucket configuration and retained objects in a customer-held Enterprise Frontier Safeguards (EFS) bucket on Amazon S3 can all be read by one Anthropic role that also puts and soft-deletes data. Its delete action is `s3:DeleteObject`, on `slab/`, `media/`, `slab-manifest/` and their counterparts under `safeguards-data/`, and object versions are never removed by it. Its `s3:ListBucket` grant stops at the retention and inventory prefixes. It also carries `s3:ListBucketMultipartUploads`, granted in advance although unused by Anthropic at the time of writing, to avoid a later update. The Terraform file names this policy `anthropic-maintenance`.